**Q: I set beta headers by hand. I added `agent-memory-2026-07-22` next to `managed-agents-2026-04-01` on my Managed Agents memory store calls, and now I get 400s. Why?**

Those two betas can't travel together on a memory store request: the combination returns a `400` error. Memory stores, the beta feature of Claude Managed Agents that persists text documents across sessions, take `agent-memory-2026-07-22`. On memory store calls, swap `managed-agents-2026-04-01` out for it, so that only one of the two is sent.

The 400 applies on the Claude API, Claude Platform on AWS, and Claude Models on Google Cloud (Anthropic managed). Leave session endpoints on `managed-agents-2026-04-01`. Amazon Bedrock is different: memory store requests there use `managed-agents-2026-04-01`, and `agent-memory-2026-07-22` should not be sent.